A qualified researcher planning a meta-analysis or secondary analysis of a trial can ask the sponsor for deidentified participant-level data. The researcher has to state the research question, and a data use agreement is required. Access comes only after the primary manuscript appears, typically 6-12 months after publication, and the data "may be available upon reasonable request" rather than being guaranteed. This is the individual participant data (IPD) sharing policy that Anthropic's clinical-trial-protocol skill drafts into preliminary protocols.